**OnChainDiligence: three boundaries compared**

The Claude marketplace listing for OnChainDiligence, a service for checking payments made by autonomous agents, draws three lines. Each one separates two things that could be confused.

**Examining a payment versus handling it**

| Agents and developers can use OnChainDiligence to | OnChainDiligence does not |
|---|---|
| inspect a proposed payment against caller-supplied policy | execute payments |
| retrieve signed receipts | hold signing keys |
| independently verify receipt evidence | custody funds |

Every entry on the left is a form of inspection, retrieval or verification. The policy used in an inspection comes from the caller.

**A claim versus an observation**

A provider claim is what an external provider says happened. Independently observed evidence is a different category, and the listing states that the two "remain explicitly separated" in OnChainDiligence. A provider's statement is kept as that provider's claim and is not merged with what was observed independently.

**A valid receipt versus a good outcome**

| A VALID result proves, under the verifier contract only | A VALID result does not by itself prove |
|---|---|
| receipt integrity | safety |
| receipt authenticity | compliance |
| | settlement |
| | service delivery |

VALID is a result that receipt verification can return. It is a statement about the receipt, and it holds only under the verifier contract. Whether the funds settled, whether the purchased service arrived, and whether the payment was safe or compliant are four matters that a VALID result alone leaves unproven.